Prompt caching gives Claude requests two benefits when they use cached content, meaning input whose processing was saved from an earlier request. Such requests execute more quickly, and the processing that reuses cached work costs less. Both benefits carry a condition: exactly the same content has to be sent repeatedly. An application whose requests never repeat content has nothing in the cache to reuse and gains neither speed nor savings.